Session creation is the moment a Go program opts into async tools for Claude Managed Agents. The option is passed alongside the agent and environment in the parameters for `client.Beta.Sessions.New`, in a field named `AsyncTools`, whose union gets `OfEnabled` pointing to an empty enabled struct.

```go
async := anthropic.BetaManagedAgentsSessionAsyncToolsParamsUnion{
    OfEnabled: &anthropic.BetaManagedAgentsSessionAsyncToolsEnabledParams{},
}
session, err := client.Beta.Sessions.New(ctx, anthropic.BetaSessionNewParams{
    Agent:         anthropic.BetaSessionNewParamsAgentUnion{OfString: anthropic.String(agent.ID)},
    EnvironmentID: environment.ID,
    AsyncTools:    async,
})
```